**Troubleshooting: heavy Claude token usage, almost no token cost**

*Symptom.* An API key in a Claude Console organization shows large token counts in the Usage and Cost Analytics API (beta), yet the cost endpoint, `GET /v1/organizations/analytics/cost`, reports very little token spend for it.

*Check.* Find out which service tier served the traffic. Get the workspace ID and key ID from the List Workspaces and List API Keys endpoints or from the Claude Console, then run this with the Python SDK, which adds the `anthropic-beta: analytics-usage-cost-2026-08-24` header itself:

```python
import anthropic

client = anthropic.Anthropic()

rows = client.beta.organization.analytics.usage.list(
    starting_at="2026-09-01T00:00:00Z",
    ending_at="2026-09-08T00:00:00Z",
    workspace_ids=["wrkspc_01JwQvzr7rXLA5AGx3HKfFUJ"],
    api_key_ids=["apikey_01Rj2N8SVvo6BePZj99NhmiT"],
    group_by=["service_tier"],
)

for row in rows:
    print(f"{row.group.service_tier}: {row.usage.total_tokens}")
```

Every printed line is a single tier, totaled over all seven days.

*Cause.* If most tokens fall under `priority`, the reports are behaving as designed. A Priority Tier commitment already pays for those requests, so their tokens add nothing to either money field in a cost row. That covers `amount`, which is the discounted cost before credits, and `list_amount`, which is the cost at list prices. The commitment fee is billed separately and never appears in this API.

*Why the cost may still be above zero.* Two charges remain. Web search performed on priority requests is billed at the standard rate. Traffic that overflows the committed capacity is served by the standard tier and priced accordingly.

*A check that still works.* Besides `amount` and `list_amount`, the `cost` object carries `currency`, which is `"USD"` in every case, and `requests`. A currency mismatch therefore cannot explain the gap.